An engineering lead has spent months tuning a product around one AI model. One part of the output is weak, and a colleague suggests handing that part to a different model. He wants to know what such a move can cost.

Rocket (Rocket.new), a single-prompt website generator, faced this choice, as Anthropic's case study recounts. Rocket had built its platform on Claude Sonnet 4 from the beginning. When users said its designs looked outdated, the team considered switching to a different model for design generation. It found that doing so meant losing the code quality and comprehensiveness it had spent months optimizing with Claude.

Rocket declined that tradeoff. Its engineers committed to achieving both depth and design quality by investing deeper in Claude's capabilities, so the company stayed with Claude for design instead of changing models.